**Letting capacity decide where a Claude request runs**

Requests can be left free to land in whichever Google Cloud region has available capacity. On Claude Models on Google Cloud (Google managed), that routing gives maximum availability and is appropriate as long as data residency is flexible. It belongs to the global endpoint, the type recommended over multi-region and regional. SDK clients reach it with the region value `"global"`, and cURL requests reach it at the host `aiplatform.googleapis.com`.